# Worked Example: Two Claude Desktop Managed MCP Servers That Need a Client Secret

An administrator adds two remote MCP servers for Claude Desktop in the Enterprise Admin Console. One signs users in through Google and the other through Box. In this example, both identity providers refuse token requests that lack the client secret, so both entries use **Bring your own client**.

**The Google server.** The administrator creates a Google client of the **Desktop app** type and pastes its secret, which begins `GOCSPX-`, into **Client secret**. The console stores the value only when **Tenant ID** is empty and **Authorization server** is exactly this array, with no trailing slash:

```json
["https://accounts.google.com"]
```

**The Box server.** The console's **Client secret** field is limited to Google Desktop-app clients, so this entry uses **Client secret helper script**, which suits any identity provider. The field takes the full path of a script installed on every device. The script prints one JSON object, `{"clientSecret": "…"}`, on stdout and exits with code `0` within 30 seconds. **Authorization server** again holds the `issuer` value exactly as the authorization server's metadata gives it:

```json
["https://api.box.com"]
```

Each entry sets only one of the two secret fields. Should a configuration file contain both, Claude Desktop uses the script.

After filling in **Authorization server**, the administrator notices that **Authorization URL** and **Token URL** are no longer shown. That is expected, because setting **Authorization server** or **Tenant ID** hides them. The pair is for an identity provider that publishes no discovery document, in which case both HTTPS endpoints are entered together.